# Two Statuses That Must Be Read Separately

Claude Platform reports a feature's data handling under more than one heading, and the headings can give different answers. Threshold compaction is a clear case. This beta feature lets the API write a summary of older conversation context partway through a request, once input tokens reach a configured threshold. Its data handling terms apply to the endpoint `/v1/messages` when a request uses `context_management`.

| Heading | Status for threshold compaction |
| --- | --- |
| Zero data retention | Eligible (restrictions apply to Covered Models) |
| HIPAA | Not eligible |

The first row is a qualified yes. The feature is eligible for zero data retention, and restrictions apply to Covered Models. The row comes with a description of how the results travel: compaction happens on the server, its results come back in the API response, and they are round-tripped through that response statelessly.

The second row is a no, and it carries no further detail or exception. Where HIPAA eligibility is a requirement, threshold compaction on `/v1/messages` with `context_management` cannot be relied on.

Two misreadings are worth avoiding. One is to see "Eligible" in the first row and carry it over to the second. Zero data retention eligibility says nothing in favor of HIPAA eligibility here, since the stated HIPAA status is the opposite. The other is to drop the parenthesis and repeat that the feature is eligible for zero data retention without conditions. An accurate one-line summary keeps all three parts: eligible for zero data retention, restricted for Covered Models, not eligible for HIPAA.